After an hour of reading help articles, a freelance translator on Claude Max still has an unresolved account problem and wonders whether a real person will ever look at it. On his plan, one can. Claude Pro, Max and Ultra subscribers have full access to three layers of help: all help documentation, Fin (Anthropic's AI support bot), and further assistance from the human Product Support team. Team and Enterprise plan owners and Console Admins have the same full access.

The Product Support team helps through the support messenger, since Anthropic offers neither phone nor live chat support. The translator starts a conversation with Fin in the messenger, and if the issue needs additional investigation or the team's input, Fin passes the inquiry along to Product Support.